`gateway.image` and `tunnel.client.image` are the `values.yaml` keys that point a Helm install of a Claude Enterprise MCP tunnel at images you built with a forward proxy's CA. The first is for `tunnel-gateway`, and the second is for `tunnel-client`. Set `repository` and `digest` under the key of each image that you built, reusing the existing `gateway` and `tunnel` keys. List a pull Secret under `imagePullSecrets` and create it before you deploy. When you render the chart, check that the images have your digests.